# Rollout plan review: four corrections to a HIPAA-ready Claude API launch

A team drafted a plan for a service that processes protected health information (PHI) through the Claude API under HIPAA readiness, using Anthropic's standard Business Associate Agreement (BAA). The reviewer changed four lines.

**Draft: "Enable HIPAA readiness on the shared organization, and roll back if other teams object."**
No rollback exists. Once enabled, the configuration is permanent and an administrator can't disable it. It is also enforced for the whole organization, so teams that need general-purpose API access should work in a separate one.

**Draft: "The on-call engineer clicks accept at 09:00."**
The agreement must be accepted by an authorized legal representative of the organization. The Claude Console also gates the flow: the Business Associate Agreement and the HIPAA Implementation Guide have to be downloaded, and each step opens only after the prior document's download. The enablement is tied to the exact BAA version that was downloaded.

**Draft: "Start production traffic at 09:05."**
Controls can take up to an hour to apply after acceptance. For an acceptance at 09:00, the plan should not assume that they are in place before 10:00.

**Draft: "Smoke-test real patient notes in the Console, debug with Claude Code, and fail over to Amazon Bedrock."**
None of the three is covered. The Console can be used to enable HIPAA readiness, but processing PHI through its interface is excluded. Claude Code is excluded too, as are the Claude Free, Pro, Max, and Ultra plans. Amazon Bedrock, like Claude Models on Google Cloud (Google managed), is partner-operated and outside Anthropic's HIPAA readiness, so the team must consult that platform's compliance documentation.